**Reply to a colleague whose Security posture results disappeared overnight**

Hi Dana,

You wrote that the Compliance API's Security posture results endpoint answered for your organization yesterday and returns 404 today, and that retrying with the parent organization's key made no difference.

The first thing I would check is whether someone turned off the Security posture page in claude.ai Organization settings, the page that rates our settings against Anthropic's recommended controls. While that page is off, the endpoint gives a 404 for the organization, and a parent organization's key receives the same 404. It stays that way until the page is turned on.

If the page is on, confirm the three availability conditions:

- The organization is on Claude Enterprise.
- Security posture is available to it.
- Its parent organization has the Compliance API enabled.

An organization on another plan, or a Claude Console organization, gets a 404 and has no Security posture activities recorded in the Activity Feed. Separately, the Compliance Access Key must carry the matching scope, which for the endpoint is `read:compliance_org_data` or `read:org_audit`.

You may find all of this in order. For some organizations the endpoint returns 404 with the three conditions met and the page never turned off.

You also asked whether the endpoint can give you last night's results once it answers again. It cannot, because it reports each control's result as of the request and has no history. For what changed, when, and who changed it, query the Activity Feed.

Best,
Marek